**How many tokens should a Claude agent loop be given?**

Data from the real workload answers this better than a guess or a fixed default. Take a representative set of tasks, run them with no budget applied, and record a total for each one. That total has two parts: everything Claude generated across all requests (text, thinking and tool calls) and the tool results the client appended in between. The generated part is read from `usage.output_tokens`, which is `response.usage.output_tokens` in the Python SDK. These totals then inform `task_budget`, the beta Messages API setting enabled on supported models by the `task-budgets-2026-03-13` header.